Owen has switched off crash reports, analytics, updates, and every other optional connection in his company's desktop deployment. He drafts a wiki line saying that nothing reaches Anthropic anymore, and a colleague points out that the provider is Microsoft Foundry.

The line is wrong. In Claude Desktop on third-party (3P), keys such as `disableEssentialTelemetry`, `disableNonessentialTelemetry`, `disableNonessentialServices`, and `disableAutoUpdates` control only the app's telemetry, update, and non-essential service connections. They do not change how the inference provider handles conversation content at the endpoint.

On Microsoft Foundry, the Claude models behind the endpoint run in an Anthropic-operated service, so conversation content reaches Anthropic-operated infrastructure whatever the keys say. That is equally true on the Claude API, Claude Platform on AWS, and Claude Models on Google Cloud (Anthropic managed). Owen's wiki page should describe the app's own connections and the provider's data path as two separate topics.